An agent in Claude Managed Agents is a reusable, versioned configuration with nine config fields. Two of them, `name` and `model`, are required. The remaining seven are `system`, `tools`, `mcp_servers`, `skills`, `multiagent`, `description` and `metadata`, and none of those is marked as required.